**We want to add a tool to our Claude Managed Agents agent but keep the regression runs reproducible. Do we need a second agent for the old behavior?**

One agent covers both. Send the change to `POST /v1/agents/{id}` rather than creating a new agent. An update that changes the agent creates a new immutable version, and a session pins to a version when it is created. Sessions already running keep theirs.

For regression runs, pin the version explicitly in `POST /v1/sessions` by passing `agent` as `{type: "agent", id, version}`. The string shorthand, such as `agent: "agent_abc123"`, uses the latest version.

One exception applies: if the agent is managed with `ant apply`, edit its file and re-run the command. An update made outside the files makes the next `ant apply` refuse to run.